**Q: Since Anthropic's small-business plugin treats all my connected tools as equals, I assume it can write to any of them without checking with me each time?**

That assumption is wrong. The plugin's connector neutrality rule (`shared/connector-neutrality.md`) makes connectors in the same category peers, so no skill ranks one ledger or one CRM above another. It lists approval gates, the points where a skill pauses for the owner's consent, among the things it does not change. Its wording is "Neutral does not mean permissive," and every write still needs the owner's yes. Peer status concerns how vendors are treated relative to each other. The plugin's README states the same commitment: nothing sends, posts, or gets paid without your say-so.